The report style guide of the clinical-trial-forecast skill, in Anthropic's anthropics/life-sciences repository, fixes the order of a forecast report. A short Summary comes first, then one narrative, then an appendix. Only two things may follow the appendix: the simulation model's parameter table and a short Methods note. The whole document runs to about 6–9k words, tables included. Separate analytical chapters, a separate analysis essay and a methods primer are all ruled out.